`ant auth logout --all` is the full reset for sign-ins in Claude's `ant` CLI. It revokes the tokens on the server and removes every profile (a stored sign-in) and every credential, including the organization and workspace settings.

```bash
ant auth logout --all
```

Without `--all`, the command is narrower: only the active profile's stored credentials are removed, and that profile still has its organization and workspace.